**The provider where pinned IDs are never recognized by Claude Code**

On other third-party providers, Claude Code labels a pinned model's `/model` row with the model's name when it knows the ID or when a `modelOverrides` entry maps a model to it. One provider is an exception in both cases, because its IDs are user-defined deployment names. There the row shows the deployment name by default, mapped or not, until a variable such as `ANTHROPIC_DEFAULT_OPUS_MODEL_NAME` supplies a display name. That provider is Microsoft Foundry.